A freight broker's C# back office has an agent that posts shipment notes to a carrier portal through an MCP server. The portal wants an OAuth login, and the developer has sketched a table of access tokens plus code to renew each one.

Claude Managed Agents, which is in beta, covers this with vaults. A vault stores OAuth credentials, and a session (one instance of an agent inside an environment) uses them for MCP tools that require authentication. The developer creates the vault and registers the credentials, then references it in the request that creates the session. The field is `vault_ids` in the API and in Python, `VaultIds` in C#, `vaultIds` in Java, `vaultIDs` in PHP and `VaultIDs` in Go, so this back office sets `VaultIds`. Anthropic manages token refresh on the developer's behalf, which removes the renewal code from the sketch.